**My plan for Microsoft Foundry was to reuse the `AnthropicClient` I already have in C#. Is there something purpose-built I should use?**

There is. The Anthropic C# SDK supports Microsoft Foundry through a separate NuGet package, `Anthropic.Foundry`, and the client class in it is `AnthropicFoundryClient`. You have two ways to supply credentials. One is `DefaultAnthropicFoundryCredentials.FromEnv()`, and the other is to pass explicit credentials. Switching over therefore means adding the `Anthropic.Foundry` package, using `AnthropicFoundryClient` for your Claude calls, and choosing one of those two credential routes. Anthropic's Microsoft Foundry setup guide has code examples.